Tom, who owns the Claude organization for a state water board's engineering group, turned on a product during the guided setup. Now he plans to repeat the change on the regular settings page, in case the guided version was only a draft.

Repeating it is unnecessary. The Claude for Government organization setup wizard makes the same changes as the matching pages in the organization admin portal. A product switch that Tom sets in the wizard's Products step is the same switch he can change later from the Config page. He can therefore handle a setting in either place: in the wizard, which presents the remaining setup items in order, or on the matching admin portal page. While setup is incomplete, the wizard opens from **Resume setup** in the portal's banner.